Datadog, Notion, and Slack were the connectors that gained central authorization in Claude at the time the capability moved from beta to general availability. They joined Asana, Atlassian, Canva, Figma, Granola, Linear, and Supabase. The capability, through which admins provision MCP connectors using their identity provider, is enterprise-managed authorization.